A crossword app splits its traffic across four models to compare hint quality: Claude Opus 5.6, Claude Opus 5.5, Claude Sonnet 5.6, and Claude Sonnet 5.5. Each can call a word-pattern function, and the developer wants to know whether fixed overhead skews the token comparison.

That overhead is the special system prompt that the Claude API automatically includes when a request uses `tools`. With `tool_choice` set to `auto` (the default, where Claude decides whether to call a tool) or `none`, it adds 285 tokens on Claude Opus 5.6 and Claude Sonnet 5.6. On Claude Opus 5.5 and Claude Sonnet 5.5 it adds 286 tokens, a difference of one.

No count for `any` or `tool` is listed for these four models. The figures assume at least one tool is provided, and they exclude the tool definitions and the `tool_use` and `tool_result` blocks.